Claude Fable 5.2, Claude Opus 5.6 and Claude Sonnet 5.6 share a 1M-token context window, 128K max output, and adaptive thinking that is always on, meaning the model decides how much to think, steered by effort. They differ in base price per million tokens, default effort on the Claude API, and reliable knowledge cutoff:

| Model | Input / output | Default effort | Cutoff |
| :-- | :-- | :-- | :-- |
| Claude Fable 5.2 | $8 / $40 | `high` | Jun 2026 |
| Claude Opus 5.6 | $4 / $20 | `medium` | Oct 2026 |
| Claude Sonnet 5.6 | $2 / $10 | `medium` | Oct 2026 |